Several colleagues have sent Amara, who supports her lab's research software, the same complaint: a command that Claude Code ran couldn't write a file and printed `Operation not permitted`. Others saw `Read-only file system` or `Device or resource busy`. All of them use Bash sandboxing, which runs Claude's shell commands in a sandbox that limits where they can write.

Amara asks each person which path the command tried to write to, because the path decides the fix:

- **A hidden credential folder, such as `~/.aws`**: run the command outside Claude Code.
- **Some other folder outside the writable folders**: add it to the `sandbox.filesystem.allowWrite` list. On Linux and WSL2, make sure that the folder exists.
- **A protected path, such as `.git/config`**: edit that file outside Claude Code.